**`source` and `content` in an `anthropic_skill` `file` block**

`source` and `content` are the two ways a `file` block gets its data in `anthropic_skill`, the Anthropic Terraform provider resource that publishes a folder of files as a skill. `source` holds the path of a file on disk and accepts binary files. `content` holds text written directly in the configuration. A block uses exactly one of the two, alongside `path`, which says where the file sits in the skill.

```hcl
file {
  path   = "brand-kit/logo.png"
  source = "skills/brand-kit/logo.png"
}

file {
  path    = "brand-kit/tone.txt"
  content = "Write in short sentences."
}
```